**How a cleanup run can wipe stored secrets**

Secrets in a Claude Managed Agents vault are purged when the vault is archived, and a file sync can trigger that archiving. The Anthropic CLI's `ant apply` (2.18.0 or later) normally only creates and renames vaults, without reading the credentials inside. Removal is different: taking a vault away with the `--prune` flag archives it, and its secrets go with it. Before tidying up a project's resources with `ant apply --prune`, check whether a vault is among the things being removed.